Sorting a support ticket into a label is the kind of short task where skipping Claude's reasoning saves time and tokens. To do that in Python with Claude Haiku 5.5, send a Messages API request to `claude-haiku-5-5`, check `block.type == "text"` on the returned content, and print `block.text`. The argument that removes thinking, accepted at `high` effort or below, is `thinking={"type": "disabled"}`.

```python
client = anthropic.Anthropic()

prompt = (
    "Classify this support ticket as billing, bug, or feature "
    "request. Reply with the label only: Please add a dark mode."
)

response = client.messages.create(
    model="claude-haiku-5-5",
    max_tokens=1024,
    thinking={"type": "disabled"},
    messages=[{"role": "user", "content": prompt}],
)

for block in response.content:
    if block.type == "text":
        print(block.text)
```